The Claude Team plan for scientists comes with physical-science examples from Anthropic, which does not tie them to a model version. In astronomy, the listed use is creating a map of the full sky in ultraviolet by combining and calibrating observations from different space telescopes, with statistical techniques filling regions where data is missing. In materials discovery, the work runs backward from target properties to candidate structures, validates them with first-principles simulations, and screens for what can be synthesized.